**We call Claude on Bedrock through Converse. I assumed mid-conversation system messages work there since Bedrock is supported. Right?**

Not through Converse. On Amazon Bedrock's bedrock-runtime, mid-conversation system messages (messages with `role` `"system"` appended inside `messages`) work through InvokeModel only, so those calls would need to use InvokeModel.

The feature is stable on these platforms:

- Claude API
- Amazon Bedrock
- Amazon Bedrock (bedrock-runtime), via InvokeModel only
- Claude Platform on AWS
- Claude Models on Google Cloud (Anthropic managed)
- Claude Models on Google Cloud (Google managed)
- Microsoft Foundry

You also need a model that supports the feature, such as `claude-opus-5-6`.